The Working Session of the MCP Apps Working Group is a 60-minute, tri-weekly meeting held on Wednesday at 08:00 Pacific. Its purpose is specification review, roadmap discussion, and app/host feedback. Meetings appear on the Model Context Protocol (MCP) community calendar under the `#mcp-apps-wg` tag, at https://meet.modelcontextprotocol.io/tag/mcp-apps-wg. Agendas and notes are kept in a public agenda document linked from the calendar entries, and the group's Discord channel is `#mcp-apps-wg`.